The limit setting on Admin API lists is interpreted by the client that sends it. In the SDK, `limit` is a page size, because iterating over results fetches further pages automatically. In the `ant` CLI, `--limit` caps the total number of results for member and invite lists, while for group and role lists it sets the page size.